Why would Claude Fable 5.2 leave repeated logic in place in one run and consolidate it in another? In Anthropic's testing on small coding tasks, the difference tracked what the prompt said about the code base. Told it was its own, the model often folded duplicates together and sometimes made related fixes unprompted. Given no such statement, or told the code was another person's, it tended to extend what was there, duplication included. The factor at work is code ownership, which Claude Fable 5.2 watches closely.